**Deciding what happens after Claude Code presents a plan**

After Claude finishes planning in Claude Code's plan mode, it shows the plan and asks how to proceed. If you like the plan and want to check every edit one at a time, pick **Yes, manually approve edits**. To have the work begin in auto mode, with a classifier reviewing actions in place of routine prompts, the option is **Yes, and use auto mode**, a label that changes in sessions without auto mode or with bypass permissions enabled. When the plan still needs work, **No, keep planning** keeps the session in plan mode while you describe the changes you want.